**The Workable Plugin on the Claude Marketplace**

Workable appears on the Claude marketplace with the tagline "Your AI assistant for Hiring and HR — inside Workable." The plugin connects an AI assistant directly to Workable. The link runs through the Workable MCP server, the component that offers the assistant a set of named tools, each one an operation on Workable data.

According to the listing, the server has 40+ tools spanning the full hiring lifecycle. It names five kinds of work that a user can do without leaving the AI interface:

1. managing jobs
2. moving candidates through pipeline stages
3. adding reviews and comments
4. handling requisitions and offers
5. accessing employee and HR data

The listing also describes how a user works with these tools. In its words, the server "turns natural language into real actions across your recruiting and HR operations." Sourcing talent, tracking approvals and pulling workforce insights are the three uses that it gives as examples.

Several of the named tools correspond to the job and HR areas in that description. For employees there are `get_employees` and `get_employee`, and for jobs there are `get_jobs` and `get_job`. Events are covered by `get_events` and `get_event`. A seventh retrieval tool, `get_account_custom_attributes`, concerns the account rather than a person, job or event. Six of these seven tools come in pairs, with one plural name and one singular name for the same kind of record.